**The .NET SDK and other toolchains missing from cloud sessions**

The .NET SDK is not pre-installed in Claude Code cloud sessions, and the same is true of any toolchain outside the pre-installed list. This holds even when the toolchain's package registry appears on the default allowlist, the set of domains a session can reach under Limited network access. Install such a toolchain with a setup script, which the cloud environment runs before Claude starts working.